Cache read prices apply to a retry after a Claude refusal only when that retry sends the refusal's token and redeems it, and those prices vary from model to model. An application working through 400 rejections gets two such chances: first a continuation of the partial response, then a resend of the original request. After that comes a tokenless resend at the normal price, which forfeits the credit and is omitted if server tools ran for the refused request. This sequence is the recovery pattern for fallback credit, a beta enabled with `fallback-credit-2026-07-01`.